Your Anthropic account team has two roles when you offer zero data retention (ZDR) to your own customers through any cloud platform. Before you accept the end-customer ZDR terms, you contact the team, since it might need to set up access. Afterward, the team is who confirms that ZDR is on for that cloud platform. Until that confirmation arrives, don't assume that ZDR is active there.